**Making replies match a fixed shape**

A developer at a freight company needs every driver's delay message turned into a record with identical fields. He wonders whether the Claude API can hold the reply to a format, or whether he has to keep rewording his prompt.

The feature he wants is called structured outputs. He writes a JSON schema, a list of the fields he needs and their value types, and sends it in the `output_config` parameter of his request. With Claude Opus 5 (`claude-opus-5`), a finished reply then follows the schema.

Two limits apply. Claude might stop before the JSON is complete, and on models later than Claude 5.5, the reply might not follow the schema. Reading `stop_reason` in the response catches both cases: `max_tokens` signals a reply cut off at the limit, and `schema_enforcement_failed` signals one that didn't follow the schema.